**Q: I review decks for a living, and my first question about any figure is where it came from. Does the pptx-author skill do anything about sourcing numbers?**

It does. One convention of the pptx-author skill in Anthropic's financial-services repository reads "Every number traces to the model." The model here is the financial model behind the deck, such as the workbook `./out/model.xlsx`. When a figure on a slide comes from `./out/model.xlsx`, Claude is told to add a footnote giving the sheet and the cell. A reviewer can then follow the footnote to that spot in the workbook. The repository's README adds that users remain responsible for verifying outputs.